**`--trust-workspace false` and git versions in self-hosted runner sessions**

`--trust-workspace false` is one way a Claude Code self-hosted runner session ends up without workspace trust. Claude Code 2.1.359 (January 5, 2027) added a version requirement for sessions in that state. Their git reads came to need git 2.29 or later in order to download the objects that are missing from a partial clone.